The MCP connector bundled with the TRES Finance plugin for Claude Code authenticates automatically via OAuth, so no API token is required. On first enable, a browser window opens for the user to log in to their TRES Finance account. Data exchanged with this connector is handled under the TRES Finance privacy policy, published at https://tres.finance/privacy-policy/.